Getting the DLLs of the Zoom Meeting SDK for Windows into a project's build output is handled automatically in the setup given by the partner-built Zoom plugin's `zoom-meeting-sdk-windows` skill. Building and running comes down to choosing x64 or x86 in Visual Studio and pressing F5. The copying from the SDK's `bin` folder to `$(OutDir)` is done by an `xcopy` command configured as a post-build event:

```cmd
xcopy /Y /D "$(SolutionDir)SDK\$(PlatformTarget)\bin\*.*" "$(OutDir)"
```